**`aws configure` and Bedrock API keys for Claude Code**

`aws configure` and Bedrock API keys are two ways to run Claude Code on Bedrock without exposing a secret key or access key. With the first, you configure the AWS CLI, then add the necessary configs and run Claude Code with Bedrock:

```bash
aws configure
```

Bedrock API keys are an AWS feature that provides API keys for Bedrock usage and doesn't require full AWS credentials. Claude Code can also be accessed through Vertex without exposing such keys.